**How does a failed advisor consultation show up?**

*Writing error handling for the Claude API advisor tool. What do failures look like, and which codes exist?*

A failed consultation in the advisor tool (beta) still arrives as an `advisor_tool_result` block. Its `content` has type `advisor_tool_result_error` and carries one field, `error_code`, with one of seven values:

- `max_uses_exceeded`
- `prompt_too_long`
- `too_many_requests`
- `overloaded`
- `unavailable`
- `execution_time_exceeded`
- `model_not_found`

As an example, going past the tool's optional `max_uses` cap on consultations per request makes `content` this object:

```json
{"type": "advisor_tool_result_error", "error_code": "max_uses_exceeded"}
```

An invalid pairing of executor (the request's `model`) and advisor (the tool's `model`) is reported differently: it returns `400 invalid_request_error`.